**Q: Checking before I set a sync date in TRES: the timestamp has to include a timezone, correct?**

Correct. The tres-settings-management skill in the TRES Finance plugin states that DateTime values passed to the `setPlatformSettings` mutation must be ISO 8601 with a timezone, in the form `"2025-01-01T00:00:00+00:00"`. The trailing `+00:00` is the timezone offset. The rule applies to DateTime arguments such as `minLastSyncedAt`, the field the skill uses to set a sync start date. Here it is in a platform-wide change for Arbitrum:

```graphql
mutation {
  setPlatformSettings(
    platform: ARBITRUM
    minLastSyncedAt: "2025-01-01T00:00:00+00:00"
  ) {
    settingsId
    platformSettings {
      minLastSyncedAt
    }
  }
}
```